**Where do I edit proxy settings on a Helm install?**

*Someone told me to change `/etc/mcp-gateway/config.yaml`, but we deployed the MCP tunnel proxy with the chart.*

That advice describes the Compose deployment. Where the MCP tunnel proxy reads its configuration depends on how you run it. Under Compose, the proxy reads the file `/etc/mcp-gateway/config.yaml`. Under Helm, it reads a rendered ConfigMap, which is populated from `gateway.config.*`. For your install, set fields such as `routes`, `log_level` or `tunnel_domain` under `gateway.config.*` so that they end up in the ConfigMap. Anyone on your team who runs the Compose version edits the YAML file instead. MCP tunnels on Claude Platform are in research preview.